**The two warnings in "Move to `v1beta1`"**

The procedure that moves self-hosted Claude Managed Agents sandboxes on GKE from Agent Sandbox `v1alpha1` to `v1beta1` flags two actions. The first is the cluster upgrade: GKE can't go back to 1.35, and 1.35 is needed to roll back to release 0.16.0 or earlier. The second is patching `storedVersions` on the Agent Sandbox custom resource definitions (CRDs). Kubernetes doesn't verify that every object was first re-stored as `v1beta1`, and once `v1alpha1` is gone, a missed object can be neither read nor deleted.